`deletion_not_run` and `organization_data_location_unknown` are the two Compliance API 503 error codes which say that a project or file delete in the new projects experience removed nothing. Neither proves that the project still exists, because an earlier call might already have deleted it, so check that first. If the content still has to be deleted, contact your Anthropic representative and supply the `request-id` header from the error response.